**Seeing changes to a user's Claude Code plugin marketplaces**

A change on Anthropic servers to the plugin marketplaces that a Claude Code user has selected produces a record in the Claude Compliance API. If one request removed every selection the user had, the required boolean `deleted_all` on that record is true. The activity type to look for in the results of `GET /v1/compliance/activities` is `claude_code_user_marketplaces_updated`.